Elena administers cloud resources for a media company that uses Claude through Google Cloud (Anthropic managed). Her manager asked for September's token totals, and she wants to fetch them with the gcloud login she already has.

The beta endpoint Get Token Usage By Dimension provides those totals. On Google Cloud (Anthropic managed), its path is appended to a project-specific address on `claude.googleapis.com`, and the Bearer token is printed by gcloud:

```bash
curl -G https://claude.googleapis.com/v1/projects/$ANTHROPIC_GOOGLE_CLOUD_PROJECT/locations/global/claudeOrganization/invoke/v1/organizations/analytics/usage \
    -H 'anthropic-version: 2026-10-21' \
    -H 'anthropic-beta: analytics-usage-cost-2026-08-24' \
    -H "Authorization: Bearer $(gcloud auth application-default print-access-token)" \
    -d 'starting_at=2026-09-01T00:00:00Z'
```

She sets `ANTHROPIC_GOOGLE_CLOUD_PROJECT` to her project and leaves the location segment as `global`. The shell runs `gcloud auth application-default print-access-token` and places its output in the `Authorization` header. Organizations with HIPAA readiness enabled cannot use this endpoint and receive a 400 error.